**Three rankings of five Claude models, including Claude Mythos 5**

Sorting the same models by different properties shows where Claude Mythos 5 (verified organizations only) stands. All five models below have a 1M-token context window and 128K max output on the synchronous Messages API, so neither property produces a ranking.

**By base price per million tokens (input / output), lowest first**
1. Claude Haiku 5.5: from $0.10 / $0.50
2. Claude Sonnet 5.6: $2 / $10
3. Claude Opus 5.6: $4 / $20
4. Claude Fable 5.2: $8 / $40
5. Claude Mythos 5: $10 / $50

**By reliable knowledge cutoff, latest first**
This cutoff is the date through which a model's knowledge is most extensive and reliable.
1. October 2026: Claude Opus 5.6 and Claude Sonnet 5.6
2. June 2026: Claude Fable 5.2 and Claude Haiku 5.5
3. January 2026: Claude Mythos 5, whose training data cutoff is January 2026 as well

**By default value of the effort parameter on the Claude API**
1. `high`: Claude Mythos 5 and Claude Fable 5.2
2. `medium`: Claude Opus 5.6, Claude Sonnet 5.6 and Claude Haiku 5.5

Claude Mythos 5 thus has the highest price and the earliest cutoff in the group, and Claude Fable 5.2 is the only other model of the five that starts at `high`.

Thinking mode adds a smaller distinction. Every model here uses adaptive thinking, in which the model decides how much to think under the guidance of effort. Anthropic marks it "always on" for Claude Mythos 5, Fable 5.2, Opus 5.6 and Sonnet 5.6, and simply "Adaptive" for Claude Haiku 5.5.